ICP-driven prospecting is a skill in the Apollo plugin for Claude Code and Cowork, where ICP stands for ideal customer profile. The user describes that profile in plain English. Apollo then searches for matching companies, bulk-enriches their firmographic data (company-level information), finds decision-makers and returns a ranked lead table with ICP fit scores.